**While testing Claude I got a response that looks like it could really help someone with a chemical attack. It wasn't a hack or a software bug, so is it even reportable?**

Yes, it is reportable. Anthropic treats Claude content that could meaningfully assist cyber, biological or chemical threats as a harmful output, and harmful outputs are a type of model safety issue. The place to report it is the Model Safety Disclosure Program, which Anthropic runs on HackerOne. Harmful outputs are listed there as their own category, alongside jailbreaks and prompt injections.

Before filing, go through the program policy for scope, reporting guidelines and the details to include. The program offers no monetary rewards.